Two friends, both product counsel at different companies, compare notes and find that the same kind of issue stopped a launch at one company and only prompted a fix at the other. One wonders whether a review framework ought to give a single answer.

The Eight-Category Launch Review Framework in Anthropic's `product-legal` plugin (anthropics/claude-for-legal) does not. It calls its categories "stable framing concepts," but whether a finding within a category rates "Needs work" or "Blocker" depends on the applicable jurisdictions, the sector regimes and the company's own calibration, stored here:

```
~/.claude/plugins/config/claude-for-legal/product-legal/CLAUDE.md
```

The plugin builds that risk calibration from the company's past launch reviews. The framework also instructs Claude to research the regulatory regimes that apply to the product's sector, audience and jurisdictions before concluding that a specific fact pattern is or isn't a problem.